An organization's attestation for a security control can be recorded, changed, renewed or cleared by an administrator, and it can also end automatically. The Compliance API puts all five of these events under one activity type, `org_security_control_attestation_updated`. To list them, filter the activity feed on that value and keep paging until `has_more` is `false`:

```
GET /v1/compliance/activities?activity_types[]=org_security_control_attestation_updated
```